# Design note: why SEP-1330 reshaped MCP's `EnumSchema`

SEP-1330 is a Standards Track proposal for the Model Context Protocol (MCP), created on 2025-08-11 and now Final. It survives as a historical record of the design as accepted, which means that the current specification, not the proposal, holds the authoritative requirements.

**The constraint.** Elicitation, where a client presents a choice to the user and sends the answer to the server, does not support arbitrary JSON types like arrays and objects. That restriction keeps the display simple for clients. The proposal held that picking several entries from an enumeration can still be implemented easily, and it introduced multi-select enum schemas on that basis. As evidence it pointed to a client implementation in fast-agent, where a group of checkboxes added minimal overhead over a single checkbox.

**The goals.** Two were stated. Standards compliance meant using patterns from the official JSON Schema specification, which existing JSON Schema validators can handle. Flexibility meant supporting plain enums as well as enums with display names, in both single-choice and multiple-choice form.

**The structure.** An untitled and a titled variety form the multi-select union, and `EnumSchema` rolls every variety into one type:

```typescript
export type MultiSelectEnumSchema =
  UntitledMultiSelectEnumSchema | TitledMultiSelectEnumSchema;

export type EnumSchema =
  SingleSelectEnumSchema | MultiSelectEnumSchema | LegacyEnumSchema;
```

**The compatibility decision.** The third member of the union, `LegacyEnumSchema`, is the older shape that supplies display names through the non-standard `enumNames` property. Keeping it preserves backwards compatibility during migration. The guarantee has an end point: code relying on `enumNames` goes on working until a deprecation strategy for the whole protocol is implemented and the legacy schema is removed.